The infrastructure-as-code plan for a crossword-hint app shows two pending deletions: last year's encryption key and the permissions granted on it. The developer pointed the project at a new key yesterday and assumes the old one is now clutter.

That plan should not be applied yet. The app calls Claude on Google Cloud's Agent Platform with Enterprise Frontier Safeguards (EFS), a beta feature that holds encrypted copies of covered prompts and responses in the project's Cloud Storage buckets. Anthropic still needs the old Cloud KMS key for the data already stored, so the key must keep working in Google Cloud with the access the team granted.

Removing a setting or turning it off carries the same obligation as replacing it, and buckets follow the rule just as keys do. The project's data controls list an `expires_at` time for a retired key or bucket, and the team keeps the resource until then.